**Q: We're about to classify a batch of tools with the ai-governance-legal plugin. Which fields of use does `/ai-inventory` count as high-risk, and what gets recorded on a match?**

The skill works from its summary of Annex III of the EU AI Act, tagged for verification against the current Act. It lists eight high-risk areas:

1. Biometric identification and categorization
2. Critical infrastructure
3. Education and vocational training
4. Employment, worker management and access to self-employment
5. Essential private and public services
6. Law enforcement
7. Migration, asylum and border control
8. Administration of justice and democratic processes

When a system matches one of them, the skill tells Claude to set the tier to `high_risk` and to note the Annex III area and subsection.